Launch is close for a podcast show-notes service that is dividing its business customers into two groups. The operations lead assumes that the newly created spaces behave like the old one, with the same caps on spending and throughput and the same US-only processing.

A new Claude workspace doesn't copy the settings of other workspaces. Before the service routes separated zero data retention (ZDR) traffic through a new workspace, someone has to check its spend and rate limits. A company that uses US-only inference, as this one does, also checks the workspace's data residency settings.

One more step depends on how the company got ZDR. If it signed ZDR terms outside the Verification Portal, it should ask its Anthropic account team before sending any traffic through a new workspace. These checks apply on the Claude API, Claude Platform on AWS, and Claude Models on Google Cloud (Anthropic managed).